If another company gave you the organization ID for your Enterprise Frontier Safeguards (EFS) bucket on Amazon S3, contact it twice. Send your AWS account's ID, the bucket name and the region before you run the Terraform apply, then tell it when the apply has finished. Questions that would otherwise go to Anthropic or the Claude Console go to that company too. Registration of the bucket is its task, and so is the final check: the company, not you, presses "Test setup".